**`413` and `414` responses from the Claude apps gateway**

A `413` from a Claude apps gateway means the request body was larger than the gateway allows, which can happen with big file or image requests. The gateway turns such a request away without first buffering the body. The cap defaults to 32 MiB, and the key to raise is `max_request_bytes` in the `limits` block of `gateway.yaml`. A `414` means the URL was too long. That response comes from `max_url_length`, also under `limits`, which has no default value and takes effect when set.